`UpdateVault` is the action that verb-based denies on vaults tend to miss on Claude Platform on AWS. Creating, deleting and archiving a vault credential all map to it, so an AWS IAM deny on `aws-external-anthropic:Create*`, `Delete*` or `Archive*` leaves those three operations allowed. To block each write route under `/v1/vaults`, deny these four actions:

```text
aws-external-anthropic:UpdateVault
aws-external-anthropic:CreateVault
aws-external-anthropic:ArchiveVault
aws-external-anthropic:DeleteVault
```